**Timeline: how srt launches a command under its seccomp filter on Linux**

Anthropic Sandbox Runtime (srt) blocks Unix socket creation on Linux with a seccomp filter, which it applies in two stages using a binary called `apply-seccomp`.

**Stage one: the outer sandbox**

1. The outer bwrap (bubblewrap) creates the sandbox with filesystem, network and PID namespace restrictions.
2. The socat processes that bridge the network start inside the sandbox. They need Unix sockets, and they run without the filter.
3. The wrapper waits until both socat processes are listening.

**Stage two: the nested namespace**

4. `apply-seccomp` creates a nested user+PID+mount namespace and remounts `/proc`. If creating the nested namespace fails, `apply-seccomp` aborts instead of running without isolation.
5. Within that namespace, `apply-seccomp` acts as PID 1, serving as init and reaper. It sets `PR_SET_DUMPABLE=0`, which makes it non-dumpable and not ptraceable.
6. `apply-seccomp` forks, applies the seccomp filter through `prctl()`, and execs the user command.
7. The user command runs under every sandbox restriction, with Unix socket creation blocked as well.

**What the nesting achieves**

Three kinds of process run without the filter: bwrap's init, the shell wrapper and the socat helpers. The nested PID namespace hides all of them from the user command, which can neither see nor address them. Since the unfiltered helpers cannot be reached via `ptrace` or `/proc/N/mem`, the seccomp boundary holds whatever value `kernel.yama.ptrace_scope` has on the host.